A repository you don't control should not get to configure the agent reviewing it. In the Claude Cookbook's scheduled repository reviewer, the agent's working directory is the reviewed repository, which may contain its own `CLAUDE.md` and `.claude/settings.json`. The recipe shuts both out of the session and also ignores the host's filesystem settings, so results match between a development laptop and the cron host. One option in the Python Claude Agent SDK covers both needs: passing an empty list as `setting_sources` in `ClaudeAgentOptions`.